**`Image could not be processed` in the Agent SDK**

`Image could not be processed` opens a text note that Claude receives in place of an image when an image block in your message has no `source` object:

```text
[Image could not be processed: image block has no source object]
```

The Claude Agent SDK passes no error to your code in this case, and Claude goes on to answer without the image. The fix is to check that every image block you send has a `source` object.